`max_tokens=0` in the Anthropic Python SDK writes a system prompt to the Claude prompt cache without generating output. This call does so for Claude Opus 5.6:

```python
client.messages.create(
    model="claude-opus-5-6",
    max_tokens=0,
    thinking={"type": "adaptive"},
    output_config={"effort": "high"},
    system=[{
        "type": "text",
        "text": SYSTEM_PROMPT,
        "cache_control": {"type": "ephemeral"},
    }],
    messages=[{"role": "user", "content": "warmup"}],
)
```

The `thinking` and `effort` values here are examples, to be swapped for whatever the real traffic sends. Both are rendered into the prompt, so different settings can write an entry that real requests never hit. Extended thinking (`thinking.type: "enabled"`) cannot be matched, because `max_tokens: 0` rejects it.